`IMeetingQAController`, returned by `GetMeetingQAController()`, runs the webinar Q&A feature in the Zoom Meeting SDK. It is one of five Windows-only engagement and collaboration controllers listed in the Zoom plugin's singleton hierarchy guide. The others are `IMeetingPollingController` (`GetMeetingPollingController()`) for polls and quizzes, `IEmojiReactionController` (`GetMeetingEmojiReactionController()`) for emoji reactions, `IMeetingWhiteboardController` (`GetMeetingWhiteboardController()`) for the collaborative whiteboard, and `IMeetingDocsController` (`GetMeetingDocsController()`) for in-meeting document sharing.